Mateo keeps his release checklist prompt in a notes app and pastes it into Claude Code before every deploy, along with a changelog template.

A skill, which is a reusable prompt in Claude Code, suits this. He creates:

```
.claude/skills/ship/SKILL.md
```

The folder name becomes the command, so typing `/ship` runs it. The file is written in plain English with no special syntax, and the easiest path is to ask Claude to write it.

Commands have been merged into skills and use the same mechanism, so the legacy path `.claude/commands/ship.md` still works and also creates `/ship`. The skill form is preferred because it provides a folder for supporting files such as reference docs, templates and helper scripts. Mateo's changelog template can live in that folder beside `SKILL.md`.